**Anatomy of a programmatic `tool_use` block**

A programmatic `tool_use` block is the request that a Claude API client receives when Claude's code, running under `code_execution_20260120` or later, calls one of the client's tools. Its `type`, `id`, `name` and `input` fields are the same ones found on a direct call, and `caller` marks it as coming from code execution.

```json
{
  "type": "tool_use",
  "id": "toolu_def456",
  "name": "query_database",
  "input": { "sql": "<sql>" },
  "caller": {
    "type": "code_execution_20260120",
    "tool_id": "srvtoolu_abc123"
  }
}
```